If repositories don't appear in Claude for an organization that uses GitHub Enterprise Cloud with Enterprise Managed Users (EMU), an organization owner can verify the state of the Claude app on GitHub. The check covers whether the needed repositories are accessible to the app and whether any permission requests are still pending. The owner finds the Claude app in the GitHub organization under Settings > Third-party Access > GitHub Apps.